**I'm new to building Claude Code plugins and don't want to guess the long names of my MCP tools. Is there a way to look them up?**

Run the `/mcp` command in Claude Code:

```bash
/mcp
```

According to the mcp-integration skill in the plugin-dev toolkit (anthropics/claude-plugins-official), its output covers four things. It lists all available MCP (Model Context Protocol) servers and the tools that each server provides. It also displays the schemas and descriptions of those tools, and it gives the full tool names to use in configuration. Those full names follow the form `mcp__plugin_<plugin-name>_<server-name>__<tool-name>`, and they are what a command lists in its `allowed-tools` frontmatter.